**`Ctrl+E` in Claude Code's transcript viewer**

`Ctrl+E` toggles showing all content while Claude Code's transcript viewer is open. It is available in the classic renderer only and not in fullscreen rendering. The shortcut can be rebound via `transcript:toggleShowAll`. The viewer is toggled with `Ctrl+O`, and running `/tui` with no argument tells you which renderer is active.